A chart paired with a short answer is what comes back when someone puts a data question to `@Claude` in Slack, the mention that reaches Claude Tag. The wording of the message decides whether delivery is one-time or repeated. Asking for a metric now produces a single result in the thread, and asking for a post on a recurring schedule makes Claude Tag deliver the chart and brief answer repeatedly.